Diego coaches a chess club and also helps organize a neighborhood choir. He wants one Discord bot for each group, both running on his home computer, with different people allowed to use each.

The Discord plugin for Claude Code supports several bots on one machine through the variable `DISCORD_STATE_DIR`. Diego points `DISCORD_STATE_DIR` at a different directory for each instance: one directory for the chess bot and another for the choir bot. This is the plugin's way of running multiple bots that have different tokens and separate allowlists. The token is the value Discord issues for a bot on its Bot page, and an allowlist is the list of who is permitted access. With a separate directory per instance, Diego's two bots don't have to share either one.